**Do I always have to put the old connect token back after a failed switch on Docker Compose, and is there a special restore command? This is for a Claude Enterprise MCP tunnel.**

Restoring is conditional: do it if you can't correct the cause immediately. It matters because the old tunnel client, which keeps serving, reads the stored token if it restarts. No separate command is involved. From the deployment directory, rerun the **Store the new token** command and enter the old token, which your secrets manager should hold until it's revoked:

```bash
(
  sudo -v && printf 'Connect token: ' && read -rs TOKEN; echo
  [ -n "$TOKEN" ] && printf %s "$TOKEN" |
    sudo install -m 0400 -o 65532 -g 65532 /dev/stdin data/connect-token &&
    sudo ls -l data/connect-token
)
```

The listing should show the current time and a size above zero.